Having just finished the first eval run of an unmodified travel-itinerary assistant built on Claude, a developer wants to browse the results before changing anything. She builds the report, opens it, finds no Summary tab, and suspects that something broke.

Nothing is broken. In the eval hill-climbing workflow for Claude-powered apps, the report builder, in its full or lite form, can be run on the flow directory (the folder holding the runs) right after the baseline. With a single variant on disk, meaning just `baseline/`, or with no `_state.json` yet, the full viewer shows only the Evals and Transcripts tabs. The Summary tab hides itself automatically until there is a second variant to compare. She can look through those two tabs now, and Summary appears once the first round's variant is on disk beside the baseline.